**`interleaved-thinking-2025-05-14` and other unneeded headers**

`interleaved-thinking-2025-05-14` is a beta header that Claude Sonnet 5.6 doesn't need, because adaptive thinking runs between tool calls automatically. Remove it when migrating Messages API code from Claude Sonnet 4.5, Claude Sonnet 4, or Claude Haiku 4.5, and remove `context-1m-2025-08-07` along with it. Code coming from Claude Sonnet 4 has two more headers to drop: `output-128k-2025-02-19` and `token-efficient-tools-2025-02-19`.